`jwt_lifetime_too_long` is the Workload Identity Federation failure reason concerning how long a token lasts. With Idira Secure Workload Access (SWA), the token is a JWT-SVID that the workload exchanges for a Claude API access token, and Anthropic by default rejects one that lasts longer than `3600` seconds. Either of two changes fixes it: lower `jwt.token_ttl` on the SWA trust domain, or raise the federation issuer's maximum lifetime in the Claude Console.